Marek runs nightly cleanup for a logistics team's test environment. His Java job removes each version of a throwaway Skill one by one and only then removes the Skill itself, because the final delete used to be refused while any version existed.

That loop became unnecessary for the beta Skills service in version 2.59.0 (2026-08-27) of the Anthropic Java SDK. From that release, `client.beta().skills().delete(...)` deleted a Skill together with all of its versions. The return type changed as well, from `SkillDeleteResponse` to `BetaDeletedSkill`:

```java
BetaDeletedSkill deleted = client.beta().skills().delete(...);
```

Marek can drop the version loop and update the variable's type. He should also check any code that counted on the old refusal as a safety net, since a call that was previously refused for a Skill with versions now removes the Skill and every version with it.